`workflows`, `subagents` and `advisor` are the members of a `multiagent_20261001` block in Claude Managed Agents (beta), and each has a default that applies when `client.beta.agents.create()` receives the block without it. `workflows` (agent-written programs that run many agents in phases) starts enabled. `subagents` (delegation to other agents) starts enabled too. `advisor` (a model consulted mid-turn) starts disabled. Writing the workflows setting explicitly is still the recommended form, shown here in Python:

```python
multiagent={"type": "multiagent_20261001", "workflows": {"type": "enabled"}}
```

Amazon Bedrock accepts only the older `coordinator` type, so these defaults do not apply there.